A criterion in the anthropics/k12-teacher-skills evaluation rubrics stands for one specific aspect of a classroom artifact generated by a large language model (LLM). The criteria are designed for LLM-as-judge prompts, in which a language model scores the material against the rubric. They are not limited to that use: human evaluators can apply them, and they can be adapted for deterministic scoring.